**Q: How widely does Warp use its self-improving skill loop?**

A: As of Anthropic's August 26, 2026 article, Warp ran the pattern across its entire open-source repo. The pattern pairs a base skill, a file of domain knowledge and instructions, with an improver skill that proposes edits to it from human feedback. Warp has separate spec-writing, review and triage agents, and each one carries its own self-improvement loop. Founder Zach Lloyd described the scale this way: "At Warp we're using a loop to manage our whole open source repo. We have hundreds of people contributing and we're doing thousands of code reviews."